Metadata extraction with Claude means having the model automatically pull important details out of legal documents and sort them into categories. Examples of such metadata are the parties involved, dates, contract terms, and specific clauses. Once extracted, this information makes large document sets easier to search, analyze, and manage. Contract management, compliance checks, and searchable databases of legal information are the uses that gain the most from it.